Parents query a school district's lunch-menu bot about next week's meals, and the district is trialing three hosting options for it. Out of habit the developer appends a release date to the model name in every environment file, believing that all Claude IDs end in one.

On these three platforms the Claude Haiku 4.5 ID carries no date:

| Platform | Model ID |
| :---- | :---- |
| Microsoft Foundry | `claude-haiku-4-5` |
| Claude Platform on AWS | `claude-haiku-4-5` |
| Amazon Bedrock | `anthropic.claude-haiku-4-5` |

Microsoft Foundry and Claude Platform on AWS share one string, while Amazon Bedrock adds the `anthropic.` prefix. Amazon Bedrock's `bedrock-runtime` endpoint is a separate entry with its own dated ID, so the Bedrock value above is not the one for that endpoint. Claude Haiku 4.5 is a legacy model, and Claude Haiku 5.5 is the current Haiku model.